**Which endpoint restores an archived project tag value in the Claude Admin API? I can't find one.**

There isn't one. An organization owner handles it on the claude.ai tags page, https://claude.ai/admin-settings/tags. The owner does these tasks there:

* Archiving or restoring a tag key
* Archiving or restoring a value on a tag key's list
* Switching a tag key between **Predefined values only** and **Any value**
* Making a tag key required on newly created projects
* Allowing a tag key on chats and sessions, or requiring it on new ones

Creation is also outside the Admin API, which can't create tag keys or projects. The beta project tag endpoints work with keys and projects that already exist.